A 400 error, the HTTP status code for a rejected request, is what Claude Sonnet 5.5 returns for two particular tool-selection settings. When a call to `claude-sonnet-5-5` fails with a 400, one cause that Anthropic documents is the type given for this parameter:

```
tool_choice
```

The types `any` and `tool` both produce the error on Sonnet 5.5, as Anthropic notes in the changelog entry announcing the model.